`ZoomMtg.i18n` is the object that manages language in Zoom Meeting SDK Web Client View, the full-page meeting experience built on the `ZoomMtg` global singleton. The `zoom-meeting-sdk-web-client-view` skill in the partner-built Zoom plugin lists four calls on it. `load` loads a language, `reload` reloads one, `getCurrentLang` gets the current language, and `getAll` gets all translations. The first two take a language code such as `'de-DE'`.

```javascript
ZoomMtg.i18n.load('de-DE');
ZoomMtg.i18n.reload('de-DE');
ZoomMtg.i18n.getCurrentLang();
ZoomMtg.i18n.getAll();
```